design-space-explore, a Claude for Manufacturing skill for generating CAD variants, has a strict compatibility requirement: Autodesk Fusion, running on the desktop, with the document open. Fusion is its only CAD backend, and there is no file-only path. If Fusion is not connected, the skill does not attempt a degraded run. It reports exactly what is needed instead.